The "Code Review findings" section of the Claude Code Review analytics dashboard, at claude.ai/analytics/code-review, reports a daily count of findings grouped by severity level. A finding is an issue that a review reports. The counts are drawn from reviews that Claude posted during the selected time range, so changing the range changes which reviews are included.